The Clinical Trial Protocol Draft Generation demo skill for Claude takes in initial documentation about a new medical device or an investigational drug and produces a first draft of a clinical trial protocol. It follows regulatory guidelines while doing so, and the drafts it generates are for phase 2 or phase 3 trials. The skill can be added in Claude.ai or installed in Claude Code. It is a sample skill, offered as a starting point to customize.